Printed CA fingerprints are a starting list, not necessarily the full one, in a Claude Enterprise MCP tunnel check. The tunnel's proxy can keep using an old certificate authority (CA) that the fingerprint command leaves out of its output. For that reason the engineer, assisted by an Owner (Owner or Primary Owner), extends the list of expected CAs with any further CA that a proxy might still be serving.